**Prototyping agents visually in the Claude Console**

Claude Managed Agents, a beta feature of the Claude API and Claude Platform on AWS, can be configured without writing any code at first. The Claude Console offers a visual agent builder where a developer creates an agent, adjusts its settings, tests it, and repeats until the result is right. Only then does the work move into an application, which runs the finished agent through the API.

An agent definition is the set of settings that describes an agent, and the builder presents its fields one by one. There are four groups:

- **Model and system prompt.** The developer selects a model and composes the system prompt in an editor that spans the full width.
- **MCP servers.** A remote MCP server is connected by entering its URL. The agent can also be authenticated here, which lets it act on the developer's behalf.
- **Tools.** Two sources widen what the agent can do: a pre-built agent toolset and MCP tools.
- **Skills.** Skills come either from Anthropic or, as custom skills, from the library that belongs to the developer's organization.

Consider a team that wants an agent to work with a remote service. A developer would choose the model, describe the job in the system prompt, paste the URL of the service's MCP server, authenticate the agent, select the tools it needs, and attach a custom skill from the organization's library. Each of those steps happens in the same builder.